Where a Model Context Protocol (MCP) server runs is the first thing to settle before connecting it to Claude. Say a developer starts a server as a process on their own machine and talks to it over stdio. That developer manages the connection and reaches for the client-side MCP helpers in the Anthropic SDK. A teammate whose server is hosted remotely at a URL, and who wants nothing from it but tool calls, can skip the MCP client entirely. The Messages API's beta MCP connector handles that second case through the `mcp_servers` API parameter.